A Claude Tag meeting prep note, which Claude posts in the user's direct message each morning for that day's meetings, can cite a thread or email behind an open item. Before raising that item in the meeting, the user should open the cited thread or email. The other person may have answered after the note was posted.